**What Claude takes from a file added to a project**

When you add a file to a classic project, Claude takes only its text, unless the file is a multimodal PDF. The length of that text matters, because extra token limits may apply based on how much content is extracted. This text-extraction-only handling, with its multimodal PDF exception, is the content type rule for classic Claude projects. The new version of projects sets its limits differently.